**Q: Do I have to pick a content block and mark it for caching by hand, or can the Claude API place the marker for me?**

The Claude API can place it for you. Set the optional `cache_control` parameter at the top level of the request body, next to `messages` and `model`. Top-level cache control automatically applies a cache_control marker to the last cacheable block in the request, so you don't need to locate that block yourself.

The parameter has the type `BetaCacheControlEphemeral` in the beta API and can also be null. The beta token counting endpoint, `POST /v1/messages/count_tokens`, accepts the same top-level `cache_control` parameter, so a body that uses it can be counted without removing it first.